MCP tool results could carry images as well as text once version 2.25.0 of the Anthropic Go SDK (anthropic-sdk-go) shipped on 2026-12-18. Code that treats every item in `mcp_tool_result` content as text needs a per-item type check, since the beta types changed those items to text or image blocks. To use the feature, a caller replaces its earlier MCP beta headers with `mcp-client-2026-11-21`.